A car-wash chain is renegotiating its cloud contracts, and the developer of its loyalty-program agent has been asked which vendors would still let a manager approve actions before they run.

That control comes from permission policies in Claude Managed Agents, the rules that decide whether a tool call is allowed, denied or held for approval. They are offered in four places: the Claude API, Claude Platform on AWS, Claude Models on Google Cloud (Anthropic managed) and Amazon Bedrock. On each one the status is beta and all models are covered.

Amazon Bedrock carries one difference for the developer to flag. There, an agent toolset or MCP toolset sent with no policy gets `auto`, under which the server determines whether to allow, deny or ask. Where `auto` isn't available, it gets `always_ask`, under which every call waits for approval.